Before switching models, a developer usually checks whether the tools an application depends on will still be there. For a move from Claude Opus 4.7 on May 28, 2026, the answer was yes, because the newer model launched with an identical set of tools and platform features. Computer use was listed as supporting it, and so were the advisor tool and task budgets. That newer model was Claude Opus 4.8.